A hackathon has ended, and a participant paying out of his own pocket wants to be sure his cloud-hosted research agent stops costing money once nobody is using it.

The Modal deployment in Anthropic's claude-cookbooks repository includes a teardown script for this, in the same `hosting/modal/` folder under `claude_agent_sdk/` as the deploy script:

```bash
python hosting/modal/teardown.py
```

The script stops the sandboxes and removes the volume so that idle resources are not billed. The sandboxes are the `modal.Sandbox` containers that run the agent's image. The volume is the `modal.Volume` that `modal_app.py` mounts at `/data` by default, where session transcripts are kept across sandbox restarts. Since teardown removes that volume, he should run it when he has finished with his sessions.